**Beginner here. I don't really get what the two strings in `group_by` each do. What happens if I delete one?**

Each string adds a breakdown to a Usage and Cost Analytics API cost request. `claude_project_id` splits cost by claude.ai project. `tags.claude_project[cost_code]` splits it by the value of a project tag, a label on a project, here with the tag key `cost_code`.

- Delete `claude_project_id`, and you get one total for each tag value, such as `CC-4410`.
- Delete `tags.claude_project[cost_code]`, and you get one total for each project.
- Delete both, and a single row totals the entire date range.

With both present, there is a row for every project and value combination that has usage or cost. Substitute your own tag key for `cost_code`, but leave `claude_project` unchanged. Both groupings are in beta, for Claude Enterprise organizations with access to project tags.